"Probably a bad parameter" is the label that a moving-company quoting tool attaches to every problem its Access Transparency checker reports. A developer triaging the queue finds one ticket that reads differently: the saved signed snapshot is genuine, yet the log cannot show that it builds on it.

This case has its own rule in the transparency log (beta, Compliance API). The snapshot is a checkpoint, a signed statement that commits to every entry so far. A consistency proof from `GET /v1/compliance/transparency_log/consistency?from={size}` shows that the current log extends that checkpoint. When the log once signed a checkpoint for you and can no longer prove that it extends it, verification has failed. The developer should classify the ticket as a verification failure and take it out of the usage-error category.